**Q: Quick one: curl command to pull a skill version straight from api.anthropic.com?**

This calls the Claude API's beta Get Skill Version endpoint:

```bash
curl https://api.anthropic.com/v1/skills/$SKILL_ID/versions/$VERSION \
    -H 'anthropic-version: 2026-10-21' \
    -H "Authorization: Bearer $ANTHROPIC_API_KEY"
```

Set `SKILL_ID` to the skill's identifier and `VERSION` to a version ID, or to `latest` for the most recent version. Your API key goes in the `Authorization` header as a bearer token, read here from `ANTHROPIC_API_KEY`, and the `anthropic-version` header is `2026-10-21`. This form is for the Claude API at `api.anthropic.com`; Claude Platform on AWS, Google Cloud (Anthropic managed) and Microsoft Foundry each use a different host and credentials.